The operations chief of a lending firm pays outside teams heavily to check by hand whether borrowers are keeping their loan promises, and asks how much of that AI can handle. Those promises are covenants, the dense protections a lender writes into a credit agreement for itself. With earlier Claude Sonnet and Opus models, Hebbia's Matrix platform could already pull out and synthesize them. As of July 2026, Hebbia was reaching for the rest of the job with Claude Fable 5: comparing the covenants against live monitoring data, flagging risks, and going as far as a first draft of the covenant review and an internal memo. Credit firms used to pay outside teams a great deal to produce that review by hand. Extraction was already working, while the multi-step analysis was what Hebbia was pursuing.